Performance in reasoning and coding was what decided a comparison of multiple AI models carried out by Snowflake, according to Anthropic's customer case study. Claude was selected, and Claude 3.5 Sonnet is the version a Snowflake product marketing lead cited for reasoning and coding ability. Following the evaluation, Snowflake built Claude into Cortex Analyst, which its customers use to convert natural language queries to SQL.